**Q: Which words shouldn't be used to compare two ledgers or two CRMs in Anthropic's small-business plugin?**

The plugin's connector neutrality rule (`shared/connector-neutrality.md`) lists ten words and phrases to avoid between connectors of the same category:

- default
- primary
- takes precedence
- fallback (as a vendor label)
- alternate
- alternative
- lesser
- backup path
- the one most owners use
- preferred

The list applies when relating same-category connectors, such as two accounting ledgers, because the rule treats them as peers. "Fallback" carries a condition: it is avoided as a label for a vendor, while the rule itself still uses the word for what the router names when nothing in a category is connected.